**The smallest stdio MCP server config (TypeScript Agent SDK)**

A `command` string is enough to describe a stdio MCP server to the TypeScript Agent SDK; no `type` field has to accompany it. A developer may add an array of strings in `args`, a `Record<string, string>` in `env`, a numeric `timeout`, a boolean `alwaysLoad`, or an explicit `type: "stdio"`. Objects of this shape have the type `McpStdioServerConfig`.

```typescript
const minimal = { command: "my-mcp-server" };

const fuller = {
  type: "stdio" as const,
  command: "node",
  args: ["server.js"],
  env: { LOG_LEVEL: "info" }
};
```